**Incident review: a Claude Managed Agents environment archived by mistake**

*Summary.* An engineer wanted to stop edits to a shared environment for one afternoon and archived it. In Managed Agents, an environment is the reusable configuration template that containers are created from, and every session needs an `environment_id` at creation.

*The action.* The engineer sent `POST /v1/environments/{id}/archive`, expecting a lock that could be lifted later. The call did make the environment read-only, but it also did two things the engineer had not planned for. New sessions could no longer reference the environment, and the change was permanent, because archived is a terminal state and the API has no unarchive operation.

*Impact.* The reporting job that creates a fresh session for each run could not use its `environment_id` any more. Sessions that were already using the environment were unaffected and carried on with their work.

*Recovery.* With no way to reverse the archive, the team created a replacement through `POST /v1/environments` and pointed the reporting job at the new ID.

*The underlying misunderstanding.* The engineer had feared that a colleague's edit would disturb sessions in progress. That could not have happened. An update, sent as `POST /v1/environments/{id}`, applies only to new containers, and existing sessions hold on to the config they started with.

*Follow-up actions.*

1. Archive an environment only when no new session will ever need it.
2. Before archiving, move every job that creates sessions to a different `environment_id`.
3. Note in the team's tooling that the update path and the archive path both use `POST` and differ only by the `/archive` suffix, although an update can be followed by another update and an archive is final.